Not every idle event marks a finished Claude Managed Agents session turn (beta). A C# client that has just reconnected, and whose session isn't `terminated`, has more to do in two situations. In one, newer input follows the idle: a `user.message` or a `user.define_outcome`. In the other, the idle is the newest status event and its stop reason is `requires_action`. Either way the client replies to the tool calls left waiting and then continues with the stream it opened.